**Request counts look low with Managed Agents**

*I count requests in an Anthropic SDK middleware. My Managed Agents agent clearly talks to the model many times per task, yet my counter barely moves. Bug?*

No bug; that is the scope of the hook. SDK middleware runs around the HTTP requests that your own SDK client sends. With Managed Agents, that means your client's calls to the Managed Agents API, and those are what the counter records. The model calls that the agent makes inside its loop are not visible to middleware, so it can't count, log or modify them. Middleware support for Managed Agents is in beta, on the Claude API, Claude Platform on AWS and Claude Models on Google Cloud (Anthropic managed).